After the Claude API live-probes a vault's MCP OAuth credential, the caller learns which credential and vault were involved (`credential_id`, `vault_id`), when the probe ran (`validated_at`, a date-time) and whether the credential has a refresh token configured (`has_refresh_token`). The overall verdict arrives in `status`, and `mcp_probe` and `refresh` carry details of a failed probe step and of a refresh attempt. All of it comes in one object tagged `type: "vault_credential_validation"`, named `BetaManagedAgentsCredentialValidation`, which the beta endpoint `POST /v1/vaults/{vault_id}/credentials/{credential_id}/mcp_oauth_validate` returns.